On a Claude Code release older than v2.1.273, a user who had not configured an AWS refresh command did not get the AWS-specific credential messages when a request was rejected. Those older versions showed them only if `awsAuthRefresh` was configured. The restriction applied to both messages: `AWS authentication failed`, used for AWS 403 responses and Amazon Bedrock 401 responses, and `AWS credentials expired or invalid`, used for 401 responses from Claude Platform on AWS and the Mantle endpoint.